Claude for Microsoft 365 is an add-in, meaning an extension that runs inside an Office application. It appears in four apps: Word, Excel, PowerPoint and Outlook. Once installed, Claude operates on whatever files and spaces the user currently has open, so the work happens in the document itself and does not require chatting elsewhere and pasting the result back.